**Q: My `post-checkout` git hook copies `.env` into fresh checkouts. New worktree sessions in Claude Desktop's Code tab come up without the file. What changed?**

**A:** Claude Desktop v4.16336.0 (2026-11-03) stopped running git's `post-checkout` hook when it makes a worktree for a Code session. That matches Claude Code, whose own worktrees run no `post-checkout` hook either. Git hooks were not switched off in general: `pre-commit` and other hooks still run for commits made in the worktree.

For your case, use `.worktreeinclude`. Ignored files listed there, such as `.env`, are copied into new worktrees, so add `.env` to `.worktreeinclude` instead of relying on the hook.